To see which workspaces are on an OpenTelemetry destination's workspace list in the Claude API, send a GET request to the `workspaces` path under that destination, filling in its `destination_id`:

```
GET /v1/organizations/telemetry_destinations/{destination_id}/workspaces
```

The results come back newest entry first, so the latest entry on the list leads. Among the Claude API's Organization endpoints, this operation is called List Telemetry Destination Workspaces.